For a pottery studio's kiln-planning tool, a developer drafts the header of an instruction folder. He labels it `Anthropic Glaze Helper` and wraps the summary in `<summary>` tags.

Both lines break the frontmatter rules for Agent Skills on the Claude API. In the YAML frontmatter of `SKILL.md`, `name` allows only lowercase letters, numbers and hyphens, stops at 64 characters, and cannot use the reserved words `anthropic` or `claude`. The `description` must be non-empty and no longer than 1,024 characters. Neither field may contain XML tags. His label has capitals, spaces and a reserved word, and his summary has tags. A valid header:

```yaml
---
name: glaze-helper
description: Plans kiln firings and scales glaze recipes for the studio.
---
```

A friendlier label can go in the optional `display_name` when the Skill is created. It allows up to 255 characters and derives from `name` when omitted.